**Does /competitive-brief only work on a whole list of rival companies? I want to compare a single feature area.**

It isn't limited to lists. `/competitive-brief` is a skill included in the Product Management plugin for Claude Cowork, and it creates a competitive analysis brief for one competitor, for several competitors, or for a feature area. Your feature-level comparison is therefore within its scope, and so is a brief on just one rival.

The skill comes already structured to build a matrix and score gaps. To use it, add the Product Management plugin in Cowork. Where an admin manages plugins, the plugin may not be available to you yet.